**Q: I'm designing a table for workspace spend limit changes pulled from Claude's Compliance API. Beyond the amounts, what other columns might I need?**

A `workspace_spend_limit_updated` activity, returned by `GET /v1/compliance/activities` when the amount of a workspace-level API spend limit changes, carries its amounts in `limit_usd` and `previous_limit_usd` and its origin in `request_source`. It can also include these optional fields, each a string or null:

- `workspace_id`
- `tagged_spend_limit_id`
- `limit_action`
- `organization_id`
- `organization_uuid`

There is an optional `created_at` string too. Because all of these are optional, make the columns nullable. The activity also has an `actor` object, an optional `id` string, and an optional `type` that defaults to `workspace_spend_limit_updated`.